**A travel agent bot that reasons between lookups**

A trip-planning assistant calls a flight search tool, then a hotel tool, then answers the traveler. Its developer wants Claude to reason while making those calls. Her loop currently resends only the tool calls and their results, and she is unsure whether that remains enough.

Thinking works inside a Claude tool-use loop, the cycle in which Claude requests a tool and the application returns the result. Claude Platform sets rules for that combination in four areas: which blocks to send back, changes made during a turn, tool choice, and where thinking appears.

She reviews her loop against each area. She checks which blocks must accompany the flight results, whether her code changes anything partway through a turn, how her tool choice fits with thinking, and where her parser should expect thinking to appear.